Shared documents, apps, dashboards and recurring workflows are the things a team can have Claude produce in a shared team workspace, according to one Claude marketplace listing. Documents can be both created and updated, apps and dashboards can be built, and recurring workflows can be set up. The workspace is the user's Type workspace, and the Type plugin is what gives Claude these abilities.